Treating nearby sensor readings as though they recorded the failure is the highest-risk error in reading sensor evidence. It can happen when, for example, a data export ends an hour short of the breakdown. The guard against it is to confirm that the exported period includes the event, to state plainly when it does not, and to refuse to substitute adjacent data. Both the risk rating and the check come from the breakdown-diagnosis skill in Anthropic's Claude for Manufacturing plugin.